A tutoring company wants its tutors to open protected sessions as hosts straight from the company dashboard. The developer copied a join call from an embeddable-view example into the full-page version and is checking which credentials it should carry.

In Client View of the Zoom Meeting SDK for Web, `ZoomMtg.join()` has four authentication parameters, as given by the `zoom-meeting-sdk-web` skill in Anthropic's knowledge-work-plugins repository. `passWord` is the meeting password, spelled with a capital W; Component View spells it `password`, so the copied code needs changing. `zak` is the host's ZAK token and is required to start a meeting. `tk` is the registration token, passed if registration is required. `obfToken` is the App Privilege Token for the 2026 requirement on apps joining meetings outside their own account.

```javascript
ZoomMtg.join({
  signature: signature,
  meetingNumber: '1234567890',
  userName: 'User Name',
  passWord: 'meeting-password', // Capital W!
  zak: hostZakToken,
});
```